**Briefing: Claude agents in portfolio optimization and advisory**

**Subject.** How Anthropic's financial services guide to building autonomous AI agents describes advisory agents built on Claude and AWS services. The guide starts from the point that not every client gets access to a firm's best advisors, and it covers three capabilities.

**Personalized investment strategies.** Claude agents generate customized proposals by integrating three inputs: client data from CRM systems, market feeds delivered via AWS Data Exchange, and macroeconomic indicators. The system also produces client-ready reports automatically. According to the guide, these contain clear reasoning, backtested performance and risk scenarios.

**Risk assessment and rebalancing.** Portfolios are monitored 24/7, which the guide says makes this work continuous. Amazon EventBridge triggers Claude's analysis when a market event or a client change occurs, and thousands of scenarios are evaluated using Monte Carlo simulations. When explaining a recommendation, Claude considers tax implications, transaction costs and client constraints. The constraints are stored in RDS, and audit trails are maintained in Amazon S3.

**Compliance and regulatory adherence.** The guide embeds compliance directly into the advisory agents. Bedrock's private endpoints deploy Claude agents fine-tuned on specific compliance policies. Pre-trade compliance validates each proposed trade against mandates, restrictions and risk limits, and required documentation, including MiFID II reports, is generated automatically.

**Services named, by job.** AWS Data Exchange supplies market feeds, Amazon EventBridge triggers analysis, RDS holds client constraints, Amazon S3 holds audit trails, and Bedrock's private endpoints deploy the compliance-tuned agents.